The JSON definitions for a smart-greenhouse agent's tools are generated from sensor firmware, and a developer pastes them into the agent's frontmatter by hand. `ant apply` (`ant` CLI 1.30.0 or later), which creates Claude API agents from files, can insert them. Under `tools`, a path or glob names YAML or JSON files, not resources:

```yaml
tools:
  - type: agent_toolset_20260401
  - ./tools/*.json
```

Each matched file holds one tool or a list of tools, and its contents enter the list where the path stands. Here is `agents/tools/read_humidity.json`:

```json
{
  "type": "custom",
  "name": "read_humidity",
  "description": "Read humidity for a greenhouse zone",
  "input_schema": {
    "type": "object",
    "properties": {"zone": {"type": "integer"}},
    "required": ["zone"]
  }
}
```

Keep such files in a subdirectory like `agents/tools/`. The command refuses to insert any file it would also read as an agent.